A stock-photo marketplace is building a nightly C# job that hands Claude a large group of caption requests together and also works with stored files. The developer guessed that both sets of SDK types would sit side by side directly under `Anthropic.Models`, and only one guess compiled.

The two features are the Batch API and the Files API, and the Anthropic C# SDK places them at different depths. Batch API types are nested beneath the Messages namespace, in `Anthropic.Models.Messages.Batches`. Files API types have a namespace of their own, `Anthropic.Models.Files`, and they are used with `client.Files`.

The nightly job needs both imports:

```csharp
using Anthropic.Models.Messages.Batches; // Batch API types
using Anthropic.Models.Files;            // Files API types (client.Files)
```